A hotel-concierge vendor is choosing a cloud for its Claude traffic, and its diagram shows one workspace per hotel chain on either option. Each workspace holds that chain's custom Agent Skills, which are uploaded folders of instructions, scripts and resources. The diagram means different things on the two platforms, because the cloud provider's IAM controls workspace access on both.

On Claude Platform on AWS, an IAM policy can name an individual workspace and grant or deny access to it, so one chain's credentials can be allowed into its workspace and denied the others.

On Claude Models on Google Cloud (Anthropic managed), an IAM role applies to every workspace in the Google Cloud project. Workspaces within one project don't limit who can read, use or manage their resources, so chains that share a project aren't separated. The vendor should review each platform's access rules before relying on workspaces to divide tenants.